**Translating one manual into 12 languages with the Claude API. I want parallelism and cache hits. Do I have to pick one?**

You can have both by staggering the launch. Keep the manual as the shared prefix, put the `cache_control` breakpoint at its end, and place the target language after it. Then send the calls in three steps:

1. Send 1 request.
2. Wait for its first streamed token, not the complete response.
3. Fire the remaining 11 together.

A prompt cache entry turns readable as soon as the response that writes it begins streaming, so those 11 read what the first request just stored. The rule is the same for any N: one first, then N-1. Sending all 12 at once would make each of them pay full price.